sec-default's process matching in Claude Code compares a process that a person's mod starts with the model calls sec-default remembers. A process matches when its argv is the command or ends in it. It also matches when it hands a remembered command or text whole, in argv or stdin, to a shell, an interpreter or a wrapper on one short list, kept in `hooks/early-run/process-repeats.ts`. Letter case folds in a text that is run, but what an allow clears is exact.